**Test plan: five cases for a linked billing error parser**

Linked billing (Claude Platform OAuth, beta) bills Claude API requests to a customer's Claude organization. A parser for its refusals should pass these cases.

**Case 1: a coded refusal on `/v1/messages`.** Expect the parser to read `error.details.error_code` from this body and the request ID from the `request-id` header.

```json
{
  "type": "error",
  "error": {
    "type": "billing_error",
    "message": "...",
    "details": {
      "error_code": "linked_organization_spend_limit_reached"
    }
  }
}
```

**Case 2: a `401` or `503` on `/v1/messages`.** The linked billing errors with these statuses have no error code. Expect a match on the HTTP status and `error.type`.

**Case 3: a refusal on `/v1/chat/completions`.** Here `error.type` is `invalid_request_error`, `error.code` carries the error type (for example `billing_error`), and the linked billing error code isn't sent. Expect a match on status plus `error.code`, and an ID taken from `x-request-id`. The result should list every candidate error, because the two `402` errors look alike on this endpoint and so do the `403` errors.

**Case 4: a `401` for an access token on `/v1/chat/completions`.** This response uses the `/v1/messages` form and the `request-id` header on both endpoints, so a parser that picks the header by endpoint alone loses the ID.

**Case 5: an error raised by the Anthropic SDK.** In Python, catch `PaymentRequiredError` for `402` or `PermissionDeniedError` for `403` and read `error_code`; TypeScript names it `errorCode`. Outside Go, one class covers every error with its status, so assert on the code as well as the class. Include a streamed variant, since `linked_organization_billing_unavailable` can arrive inside a streamed reply.

Every case shares one more assertion: the log contains the whole `error.message` and the request ID.